# Troubleshooting: the HIPAA compliance card in the Claude Console

The **HIPAA compliance** card is where an eligible organization accepts Anthropic's standard Business Associate Agreement (BAA) and enables HIPAA readiness, the Claude API arrangement for processing protected health information (PHI). It lives on the Data privacy page, `platform.claude.com/data-controls/privacy`.

**Symptom: no card appears.** Work through these causes.

- *Permissions.* The card is shown to organization admins with the HIPAA management permission. If you aren't one, ask an admin to carry out the enablement.
- *Dropdown selection.* Look for a dropdown menu at the top of the page. If there is one, select **Organization**.
- *A no-PHI record.* To get Enterprise Frontier Safeguards (EFS) for an organization, a company confirms that the organization doesn't process PHI, and Anthropic records this. The Console then hides the card. A negotiated BAA is no workaround, because the record blocks both setup paths. Run PHI workloads in a separate organization.
- *Any other reason.* An admin who still can't see the card should contact the Anthropic sales team at https://claude.com/contact-sales. Anthropic then executes the BAA and enables HIPAA readiness for the organization.

**Symptom: the card appears, but Enable is disabled.** An organization admin should contact Anthropic support (https://support.claude.com) or the account team.

**Situation: the organization has a zero data retention (ZDR) arrangement.** Self-serve HIPAA configuration is unavailable to such an organization. To learn how the BAA applies alongside ZDR, read the HIPAA Implementation Guide in the Anthropic Trust Center at https://trust.anthropic.com/resources.